**Q: I've been a developer for years, so let me check I have this straight. Anthropic's 2026 Agentic Coding Trends Report claims AI can take on whole implementation workflows, including things like tests and docs?**

That is correct. Anthropic's 2026 Agentic Coding Trends Report says engineering teams discovered that AI can now handle entire implementation workflows. It names four kinds of work as part of those workflows: writing tests, debugging failures, generating documentation, and navigating increasingly complex codebases. Tests and documentation are both on that list, alongside tracking down failures and finding a way through codebases that are growing more complex. The report presents this as a discovery made by engineering teams, and it states it together with its claim that coding agents moved in 2025 from experimental tools to production systems.